A seed-catalog retailer on Argo CD 3.1 wants every sync of its Claude Enterprise MCP tunnel to deliver exactly the chart that its engineer checked, not something published later under the same label.

On Argo CD 3.1 or later, an `oci://` source pinned by digest does this:

```yaml
source:
  repoURL: oci://us-docker.pkg.dev/anthropic-public-registry/charts/tunnel
  path: .
  targetRevision: <chart-digest>
```

The engineer replaces `<chart-digest>` with the digest of the verified chart and puts the chart's values under `helm.valuesObject` inside the same `source` block.

The digest needs to remain in `targetRevision`. If a version number goes there instead, Argo CD deploys whichever chart the registry serves. Releases of Argo CD older than 3.1 use a source with a `chart` field, which takes only a version.